Azure prerequisites for Claude's customer-managed encryption keys (CMEK) cover permissions and logging. On the Azure Key Vault, you must be able to create keys and assign RBAC roles. In the Entra tenant, you must be able to create service principals, which takes Application Administrator, Cloud Application Administrator, or an equivalent custom role. The vault also needs a diagnostic setting for the `AuditEvent` log category; without it, Anthropic's key operations leave no audit trail.